**How do I get onto Claude API version `2026-10-21` from Ruby?**

*Experienced with the gem, but the API versioning is new to me. Which API version do my Ruby requests use, and how do I move to `2026-10-21`?*

Every request to the Claude API uses an API version, and in the Anthropic Ruby SDK that version is tied to the SDK's major version. Your requests use whichever API version was current when that major version was released. Moving to a newer API version means upgrading to a new major version of the `anthropic` gem.

Ruby SDK version 2.0.0 is the first to use `2026-10-21`, so an app on an earlier major version needs that upgrade. Anthropic's guide "Migrating to API version 2026-10-21" explains how to do it.